Having reviewed a scored list of trade show leads, a channel sales rep approves twelve of them and skips the rest. She wants only those twelve added to her team's workspace, each tied to the right person or company.

List Mode in the Common Room plugin's prospect skill ends by saving just the approved rows, using the skill's Step 5 save procedure. That procedure shows what will be written, checks for duplicates, creates records with `commonroom_create_object`, asks about a segment, and reports what was saved, already existed, added to a segment, skipped or failed. In List Mode, Claude creates each record from its own email, LinkedIn URL or domain, or from its Prospector ID when the earlier lookup in Common Room's Prospector found one. The rows she skipped are not saved.